**`ending_at` when it is omitted**

`ending_at` has a default in Claude Platform's beta Usage and Cost Analytics API: the earlier of the current time and 31 days after `starting_at`. That default matches the 31-day maximum that any one request may span. The parameter can be left out only when `time_bucket_width` isn't set. Requests that group by claude.ai project or project tag follow their own limits for the range, the time bucket, and `ending_at`.